SEP-1613, SEP-2106, SEP-986, SEP-973 and SEP-1319 are Final Standards Track Specification Enhancement Proposals (SEPs) on schemas, naming and metadata in the Model Context Protocol (MCP). SEP-1613 (created 2025-10-06) establishes JSON Schema 2020-12 as MCP's default dialect. SEP-2106 (2026-01-06) has tool `inputSchema` and `outputSchema` conform to JSON Schema 2020-12. SEP-986 (2025-07-16) specifies the format for tool names. SEP-973 (2025-07-15) exposes additional metadata for implementations, resources, tools and prompts. SEP-1319 (2025-08-08) decouples the request payload from the RPC methods definition.